Suppose a developer has made sensible edits to a Claude-powered app for two or three rounds running, and each time the eval's test score has stayed within the noise band, meaning the movement can't be told apart from chance. Writing a further round of content is the wrong next step. That pattern marks a stalled hill-climbing loop, and it calls for a categorization round: a single round devoted to sorting what still fails by root cause, with content iteration paused.